Five machines from three different makes all carry the same comment on the same day: "Spindle noise reported. Could not reproduce. Monitored." A machinist whose mill has just gone down asks whether that counts as proof of a spindle problem on her machine.

Under the breakdown-diagnosis skill in Anthropic's Claude for Manufacturing plugin, it does not. The skill's reference treats such text as a default phrase picked from the maintenance system, not as five observations. Close-out text shared across makes is still shown, but it carries the label "same text on N assets — not specific to this machine" and is never cited as this asset's evidence.

Sibling machines of the same model are treated differently. When the same failure appears on them, Claude does cite it, as a fleet pattern.